**`@claude approvals rerun` without a SHA on a fork**

When a maintainer, someone with write access, posts `@claude approvals rerun` on a fork's pull request and leaves out the SHA, the command can cover the commit that was latest at the moment of the comment. Claude Approvals uses this command, outside observe mode, for vouching, the step after which classifiers such as Code Review can run for a fork's commit. The standard form names the commit: read the change, add the latest commit's full SHA after the command, and make that the comment's only text.